**Which comes first: a bug that hits every chat on turn 2, or one that hits 10% of chats around turn 30?**

The turn-2 bug. On Claude API models with preserved thinking, such as Claude Fable 5.1 or Claude Haiku 5.5, a `thinking` block stays valid only while everything sent before it is unchanged. Once your harness edits earlier history, the reasoning after the edit point is lost, and a conversation that breaks early loses more blocks than one that breaks late. Your first bug is both earlier and more widespread, so it costs more turns of reasoning, and turns of reasoning lost is the measure for ranking causes during a preserved-thinking migration.